With a vendor review coming up, a buyer wants to learn where an assistant would look up what was ordered, what arrived, what was rejected and who else could supply a part. For Infor M3 plants, the Claude for Manufacturing plugin reads purchase orders with `PPS200MI_SearchHead` and `PPS200MI_LstLine`, which stand in for NetSuite's `purchaseorder` and give fields including `PurchasePrice`, `OrderedQuantity`, `ReceivedQuantity` and `RejectedQuantity`. Receipts come from `PPS200MI_LstReceiptsByPO` (NetSuite `itemreceipt`), with `ReceivingNumber`, `TransactionDate` and `ReportedQuantity`. Suppliers come from `CRS620MI_SearchSupplier` and `PPS115MI_LstAltSupplier` (NetSuite `vendor`), with `SupplierNumber`, `SupplierName`, `Status` and `Country`.